Scanning a monorepo or another very large repository gives more deterministic, better-focused results when the area under review is narrowed. Code outside that area remains reachable, though, since Claude may follow logic into it and draw context from it when necessary, even from folders that were left out. In Claude Security (beta, for Claude Enterprise), the narrowing is done on each repository by setting a folder scope and listing excluded folders.